`session.status_idle` is the Claude Managed Agents (beta) event that reports a session going idle, and it needs extra care after an interrupt. In a session with workflow runs, which are executions of programs the agent writes to run many agents, an idle caused by your own interrupt does not signal completion. Once you have interrupted, only a `session.status_idle` that follows your next `user.message` or `user.define_outcome` counts toward deciding that the work is done.